**Q: Which models can resume a turn? We run a mix of Opus, Sonnet and Haiku.**

Resumable Messages, the beta feature for continuing a paused turn in a further request (beta header `resumption-2026-10-08`), supports 14 Claude models:

- **Fable:** `claude-fable-5-2`, `claude-fable-5-1`, `claude-fable-5`
- **Mythos:** `claude-mythos-5-2`, `claude-mythos-5-1`, `claude-mythos-5`
- **Opus:** `claude-opus-5-6`, `claude-opus-5-5`, `claude-opus-5`, `claude-opus-4-8`
- **Sonnet:** `claude-sonnet-5-6`, `claude-sonnet-5-5`, `claude-sonnet-5`
- **Haiku:** `claude-haiku-5-5`

All three of your families are represented, but check the exact versions in your mix against these IDs. The only Haiku entry is `claude-haiku-5-5`, and `claude-opus-4-8` is the only supported model with a version 4 ID.